Anyone adding material to a Claude project should expect the text of each file to be the part that Claude extracts. A DOCX or RTF document uploaded to a project, for instance, contributes its written content only. This text-only handling is the content rule for project files, and multimodal PDFs are the single case that falls outside it.